**Code review: a group sync job for Claude Enterprise**

The pull request adds a job that keeps Claude Enterprise (claude.ai) groups up to date through the Admin API. Its plan lists these calls, and its Enterprise Admin API key has only the `read:rbac_groups` scope.

```text
1. GET    /v1/organizations/rbac_groups
2. POST   /v1/organizations/rbac_groups
3. POST   /v1/organizations/rbac_groups/{rbac_group_id}/members
4. DELETE /v1/organizations/rbac_groups/{rbac_group_id}     # drop one person
5. TODO: attach a custom role to the new group
```

**Scope.** `read:rbac_groups` covers group `GET` endpoints, so it is enough for step 1 and nothing else in this list. Creating a group in step 2 and adding a member in step 3 are group `POST` calls. Those, and group `DELETE` calls, require `write:rbac_groups`.

**Step 4 is a blocking bug.** A `DELETE` on `/v1/organizations/rbac_groups/{rbac_group_id}` deletes the group itself. To take one person out, use the membership path:

```text
DELETE /v1/organizations/rbac_groups/{rbac_group_id}/members/{user_id}
```

To decide who needs adding or dropping, first read the current roster with `GET /v1/organizations/rbac_groups/{rbac_group_id}/members`.

**Step 5 cannot be automated here.** The Admin API reads custom roles and their group attachments but has no way to change them. An administrator attaches the role at https://claude.ai/admin-settings. The job can verify the result afterward, because reading a group with `GET /v1/organizations/rbac_groups/{rbac_group_id}` shows the custom roles attached to it.

**Renames.** If a team changes its name, don't delete and recreate the group. `POST /v1/organizations/rbac_groups/{rbac_group_id}` renames the existing one.